**`prefix_diff.py` came back clean, so my thinking trimmer is fine?**

*It removes one thinking block at a time from the end of the history on the Claude API.*

A clean result doesn't cover everything here. `prefix_diff.py`, the diff script used when migrating to preserved thinking, does not test one rule: thinking blocks in the same turn with no other block between them are checked together. Preserved thinking (the API's verification of replayed thinking blocks) treats such neighbors as one group, so you leave out all of them or none. If a turn's content runs `thinking`, `thinking`, `text`, removing only the second `thinking` block splits the group. Make your trimmer find each run of adjacent thinking blocks in a turn and handle it as a unit, and test that yourself.